A migration checklist for Claude Platform on AWS should include a rate limit review ahead of the step that redirects production requests. Compare the new organization's limits with the load you intend to send, and use the Claude Console to request an increase where they fall short. The review matters because of where a freshly created organization is placed: on the Start tier.